# The `schema_enforcement_failed` stop reason in Claude structured outputs

Structured outputs in the Claude API constrain a response to a JSON schema. The schema applies either to JSON output or to the input of a strict tool, which is a tool defined with `strict: true`. In rare cases a response still doesn't match its schema. On models later than Claude 5.5, the stop reason `schema_enforcement_failed` can tell you that this happened.

Despite its name, this stop reason normally arrives as a successful HTTP response. The status code is 200 and `stop_reason` is `"schema_enforcement_failed"`. The `stop_details` field is `null`, which reads as `None` in Python, `nil` in Ruby and `Optional.empty()` in Java. When the response is streamed, the stop reason comes in the `message_delta` event. A few platforms and features change what you receive. Amazon Bedrock, for example, reports the failure as an error.

The body of the response can't be trusted to hold usable data. `content` can be empty, and the JSON can be cut short or missing entirely. You're billed for the response regardless.

Strict tool calls are trimmed at the point of failure. The call that doesn't match its schema is left out, and so is every call after it. Calls before it can remain. Suppose a response would have held three strict calls and the second one doesn't match: the first can stay, while the second and third are left out. On a stream, the block for the failed call can stay open.